`allowMobileSimulatorToolsOutsideSandbox` is a Claude Code setting in the tools group. It lets Claude use the desktop iOS Simulator pane in places where managed settings require the sandbox. The key has the `Managed` scope, so it goes only in the settings an organization deploys and not in user, project or local settings files.